**Is there a Claude API call that gives me a summary of activity across my whole organization over some stretch of dates?**

Yes. The Claude API has a beta endpoint named Get Activity Summaries, and it does this job. You send a GET request to its path:

```
GET /v1/organizations/analytics/summaries
```

The response contains activity summaries that are organization-wide, meaning that they cover your organization as a whole, and they apply to a date range. In the Claude API reference on platform.claude.com, the endpoint appears on the Summaries page among the beta organization analytics endpoints.